**I'm new to the Claude Agent SDK for TypeScript and developing on a Mac with the sandbox on. I'd like the agent's commands to be able to clone a git repo into the working directory. Is there a setting for that?**

There is. Release 0.3.346 of the Claude Agent SDK for TypeScript added `sandbox.allowNewRepositories` to the `Settings` type. On macOS, it lets sandboxed commands clone git repositories in the working directory, and it also lets them create git repositories there.

Keep its scope in mind: the setting is for macOS, and it covers repositories in the working directory. If the field doesn't show up on your `Settings` type, check that your SDK version is 0.3.346 or newer.